**My Java agent's system prompt is two lines, but its tool definitions are huge. Can Claude's prompt caching do anything for me, or is it system-prompt only?**

It reaches further than the system prompt. Besides `TextBlockParam`, two other builders in the Claude Java SDK accept a `CacheControlEphemeral`, the object that carries cache control. One is `Tool.builder()`, which suits your case because the setting goes on a tool definition. The other is `MessageCreateParams.Builder`, which has a top-level `.cacheControl(...)` on the request itself.

```java
CacheControlEphemeral cache = CacheControlEphemeral.builder().build();

// on a tool definition (rest of the builder omitted)
Tool.builder().cacheControl(cache)

// on the request (rest of the builder omitted)
MessageCreateParams.builder().cacheControl(cache)
```

Whichever placement you choose, verify cache hits with `response.usage().cacheCreationInputTokens()` and `response.usage().cacheReadInputTokens()`.